To give an organization on a Claude Team or Enterprise plan the feature that runs related work as parallel threads, an Owner can switch it on. The path is Organization settings, then Projects, written in Anthropic's November 30, 2026 changelog as Organization settings > Projects. What gets enabled there is the new Projects, which that changelog entry announced as a beta.